Meta's Ad Library page shows why `quickdesign spy add` returned `ad_count: 0` for a brand added to QuickDesign Spy Brands. Open this URL in a browser:

```
https://www.facebook.com/ads/library/?active_status=active&view_all_page_id=<page_id>
```

An empty page means the brand has no active ads, and the result can be accepted. If ads appear, the scrape partially failed, though the brand row is otherwise correct. There is no `quickdesign spy refresh-ads` subcommand yet to retry with, so the QuickDesign skill tells Claude to flag the gap to the user as a known follow-up.